**I thought MCP prompts stopped at text and pictures. Is there any way to include a sound recording?**

There is. The Model Context Protocol (MCP) specification version 2026-07-28 defines audio content for prompt messages. It lets a message include audio information, for multi-modal interactions where audio context matters. Set `type` to `audio`:

```json
{
  "type": "audio",
  "data": "base64-encoded-audio-data",
  "mimeType": "audio/wav"
}
```

The requirements match those for image content. The audio data must be base64-encoded, and the content must include a valid MIME type, such as `audio/wav` for a WAV recording. The object goes in the message's `content` field, alongside a `role` of "user" or "assistant".